`costBasisGetStatus` is the TRES Finance query that the tres-cost-basis skill tells Claude to poll about every 10 seconds after `triggerCostBasis` returns `success: true`. While the status is `IN_PROGRESS`, Claude shows a brief wait message. It does not present results or offer report downloads until the status is `DONE`. According to the skill, the calculation typically takes 10–60 seconds for small organizations but can take minutes for large ones.

```graphql
query CostBasisGetStatus {
  costBasisGetStatus {
    status
    firstStartedAt
    lastFinishedAt
    updatedAt
  }
}
```